Someone who knows Rust, is comfortable with its async/await syntax and has familiarity with large language models like Claude has the background expected for building a first Model Context Protocol (MCP) server in Rust. Those three items are the prerequisite knowledge for the Rust track of MCP's weather server quickstart, titled "Build an MCP server", in docs revision 2026-07-28.